Seeing what is happening and collaborating in real time are the two benefits Anthropic named when it described a change to Claude's tool connections on January 26, 2026. Taking actions in a user's tools was not the new part, since Claude already connected to them and acted on the user's behalf. The new part was that the tools now appear right in the conversation as interactive connectors, delivered through MCP Apps.